An engineer at a fitness app company deployed Claude's private link to the workout catalog through Kustomize, under the install name `catalog-tunnel`. The teardown instructions show only Helm and Docker Compose variants, and the Helm commands say `mcp-tunnel`. He wonders which ones apply.

Removal of an MCP tunnel in Claude Enterprise follows these defaults unless a step says otherwise. Helm commands use `values.yaml` and the name `mcp-tunnel`. Docker Compose commands run in the install's deployment directory. Installs made with Argo CD or `kubectl apply`, including Kustomize, follow the Helm instructions wherever their tool has none of its own.

An install with another name uses that name in place of `mcp-tunnel` in each step and command. He therefore follows the Helm path, and `kubectl -n mcp-tunnel get pods` becomes:

```bash
kubectl -n catalog-tunnel get pods
```